Claude Code's security review GitHub action, which checks new pull requests for vulnerabilities, can be adapted to the team that uses it. It applies customizable rules to filter out false positives and known issues. The action also integrates with a team's existing CI/CD pipeline, and it can be customized to match that team's security policies.